A code reviewer reading Claude Managed Agents (beta) code can miss an absent header, because the Anthropic SDK fills in beta headers for session and agent calls without being asked. File listing by session is the call to check. It requires `managed-agents-2026-04-01`, and it runs through `client.beta.files`, a namespace that leaves this header off. The reviewer should look for an explicit `betas` value next to `scope_id`, as in this TypeScript-style call:

```typescript
client.beta.files.list({
  scope_id: session.id,
  betas: ["managed-agents-2026-04-01"],
})
```